PR Steward, the Claude Code feature for GitHub pull requests, has to read the `steward:` block in `.claude/skills/steward/SKILL.md` to work on pull requests from another service's bot on github.com. If PR Steward can't read the block, the block must be fixed. Its comment about the problem isn't necessarily on the pull request you're looking at; it may be on another pull request from a bot.